`DISABLE_TELEMETRY` is a Claude Code environment variable that opts you out of telemetry. Any non-empty value activates it, with `1` as the usual choice, and it also disables feature-flag fetching. It differs from most on/off variables in one respect: a value of `0` or `false` is still non-empty, so it still opts out. Turning telemetry back on requires unsetting the variable.

```bash
export DISABLE_TELEMETRY=1
claude
```